Before starting on a checkout form, freelance developer Owen wants to make sure his coding agent looks up current advice on forms right now. He would rather trigger the lookup himself than wait for it to happen on its own.

The Modern Web Guidance plugin in the Claude marketplace has a command for that:

```
/modern-web-guidance
```

Using `/modern-web-guidance` explicitly triggers a search for guidance on a specific web feature or use case. It complements the skill's automatic activation, which occurs when the agent works on web UI, layout, scroll/motion features, performance optimization, or Web APIs. Forms are one of the areas spanned by the plugin's 129 real-world developer use cases, so Owen's topic is within its coverage. He runs the command with forms as the use case he wants guidance on.